# Worked Example: `/brainstorm` on an AI Search Proposal

The `/brainstorm` command in Anthropic's Product Management plugin lets a product manager work through a product idea, a problem space, or a strategic question with a thinking partner. It supports divergent ideation, assumption testing, and strategy exploration, and it uses frameworks such as How Might We, Jobs-to-be-Done, First Principles, and Opportunity Solution Trees.

The plugin's README gives an illustrative session that opens with a proposed solution:

```
You: /brainstorm Should we add AI-powered search to our product?
Claude: Before we jump to AI search — what problem are your users hitting with search today?
You: They can't find things. Support tickets about "can't find X" are our #2 category.
Claude: That's a discovery problem, not necessarily a search technology problem. Let me push on this...
```

In this illustration, AI search is not accepted straight away. The first reply asks which user problem lies behind the proposal. Three more steps follow:

1. The session explores whether the issue is search quality, information architecture, or content discoverability.
2. Five distinct approaches are generated, ranging from better taxonomy to AI search to guided navigation.
3. Assumptions are challenged, and the cheapest experiment for testing the riskiest one is suggested.

The related skill in the plugin is `product-brainstorming`. It names four modes of brainstorming: problem exploration, solution ideation, assumption testing, and strategy. Beyond those modes, the skill covers product management frameworks, how a session is structured, and the behaviors of a thinking partner.